In the single-agent-loop skill from Anthropic's anthropics/single-agent-loop-kit repository, each change to the multi-agent system is scored by running the eval as a new variant. Variants take their numbers from the order in which changes are made, not from their place in the worklist of `single-loop/PLAN.md`. The first change made is therefore `v1`.